**Q: Does the Clear Street Studio connector for Claude only show one account at a time? I hold several and want an overall view of holdings and P&L.**

It isn't limited to a single account. The Clear Street Studio connector, which links Claude to your Clear Street accounts, lets you view holdings and profit-and-loss figures across your accounts. Three kinds of information fall under this heading: custodial holdings, real-time holdings and P&L summaries. One limit applies, according to the connector's listing in the Claude marketplace: Claude only sees the accounts and data that your Clear Street Studio permissions allow, so the cross-account view covers only those accounts.